# Worked example: pacing one run against the last

Suppose an operator asks the merchant agent from Anthropic's anthropics/commerce-agents repository how a current run is pacing against the previous run of the same thing. The agent's `performance-insights` skill treats this as pace against a comparable, meaning the last run of the same thing or peers at the same point in the cycle.

**Fetching.** The comparable is read as its own `query_metrics` series. Here the two series differ only by period, so they share a name, and the display tool `present_metrics` can show only the last one read. The skill's instruction is to query the current period last and present it, then give the previous run's figures in the text with their period. Had the series come back under different names, both would go in `present_metrics`.

**Checking dates.** The current series' latest date marks the end of what the data covers. If the run extends beyond it, the period is partial. The skill gives two options: compare with the matching part of the baseline, or declare the comparison partial against complete with both end dates.

**Stating the gap.** The reply names the comparable, says why it is comparable, and reports the gap at the same point in the cycle instead of the two totals.

**If there was no previous run.** For a first run or first season, the agent is to say that no comparable exists, give the pace on its own terms, and offer the nearest substitute the data holds, labeled as a substitute.

**The finished answer.** It meets the skill's stated aim when it carries an actionable takeaway, the figure behind it, the comparison it rests on, and the reads it came from.